**What a delegated helper knows when it starts**

After an hour of discussing a billing bug, Omar has Claude Code hand test-writing to a separate helper. The helper follows project conventions but doesn't know the hour's discussion.

That helper is a subagent, spawned on demand by the user or Claude. It starts with fresh, isolated context that includes:

- its own system prompt
- the full content of skills listed in its `skills:` field
- CLAUDE.md and git status
- whatever the lead agent passes in the prompt

The bug details should therefore go into that prompt.

Some agents start with less. The built-in Explore and Plan agents get neither CLAUDE.md nor git status, and an agent whose definition sets `omitClaudeMd` starts without the user, project, and local CLAUDE.md files. A fork differs again, receiving the parent's conversation so far, system prompt, and tools.